To let Claude keep working while a long-running job is under way, the job can be passed to an MCP server, which later returns the result to Claude. A connector that supports tasks is needed for this handoff. The capability is known as background MCP tasks, because an MCP tool call starts the task in the background.